A marketing copy tool offers a button that produces three alternative follow-ups from the same point in a chat. The developer plans to fire three requests that all pick up from one earlier Claude reply held on the server.

Message threads (beta) on the Claude Messages API don't branch that way. A thread is append-only, and each response `id` can be continued once. A continue request must put the latest response `id` in `previous_message_id`:

```json
"thread": {"type": "continue", "previous_message_id": "<previous response id>"}
```

For the main chat, his code should replace the saved `id` after each response so that the next turn uses the newest one. For the alternatives, one `id` can't serve three requests. He can send the conversation up to that point from his own copy, either as ordinary requests without `thread` or as new create requests with `system` and `tools`.